`"system": null` is still an error on a continue request of a Claude API message thread (beta), meaning any request after the one that created the thread. The API returns a 400 whenever `system` or `tools` is present there, with a real value or with `null`. Send both fields on the create request only, along with any `cache_control` breakpoints placed on them, and the thread keeps them for later turns. The SDK thread helper strips the two fields from continue requests without any work from you.